The QuickDesign skill's first-frame reference, `first-frame-not-camera-motion.md` in anthropics/claude-plugins-community, holds that the important thing in a multi-segment UGC (user-generated content style) video is where each segment starts visually. Its explanation is about the cut: the viewer's eye snaps to wherever frame 1 of the next segment lands. That opening frame therefore becomes the new shot the viewer sees.